Dana was on unreliable train Wi-Fi when she asked Claude Code to read a framework's changelog, and the fetch ended with `Unable to verify if domain example.com is safe to fetch`. Back at her desk on a stable connection, she wonders whether Claude Code has remembered that failure and whether she must clear something before trying again.

There is no stored failure to clear. Claude Code's WebFetch tool checks a URL's hostname against Anthropic's domain safety blocklist at `api.anthropic.com` before requesting the page, and Claude Code doesn't cache a check that failed. The next fetch of that domain runs the check afresh, so Dana can simply ask for the changelog again.

One caution applies when the failure was the `rate-limited` kind (HTTP `429`). That message permits a single later attempt and tells Claude to stop if the second try is rate-limited as well.